Does hosting the sandbox yourself cost you any tools for inspecting or correcting memories in Claude Managed Agents (beta)? It doesn't. Your worker takes over downloading and syncing each memory store, while memory versions, redaction, and viewing or editing in the Claude Console behave as they do for cloud sessions. To follow what the agent reads from or writes to memory, look for regular tool events in the session's event stream.